**Which region processes a Messages API request**

The geographic region for inference on a request to Claude's beta Messages API comes from one of two places. If the request says nothing about region, the workspace setting `default_inference_geo` supplies it. To name the region for an individual call instead, include a string in the request body under the optional parameter `inference_geo`.

```json
"max_tokens": 1024,
"inference_geo": "<region>"
```